**I'm a developer building on the Claude API. Is the US-only inference toggle our admin enabled the place to look for my API calls' inference location?**

Look elsewhere for the API. The US-only inference setting applies to your Claude Enterprise organization. It's available on usage-based Enterprise plans, where it keeps inference, the model processing that generates Claude's responses, on US servers across all the Claude apps, including Claude Code and Claude Desktop.

Inference location options for the Claude API are handled as their own topic, under data residency in the Claude API Docs. The setting's 1.1x rate for Claude Opus 4.6, Claude Sonnet 4.6, and later models references standard API rates, but it describes billing for your Enterprise organization's usage.